**Three fates of an argument in the `anthropic` Python SDK 1.x**

A keyword argument that worked in a 0.x release of the Python SDK can meet one of three ends in 1.x: it disappears and leaves nothing to do, it narrows in meaning, or its job passes to the server. Each case calls for a different amount of editing.

*Disappearance.* The `parse()` helpers, `messages.parse` and `beta.messages.parse`, have no `stream` argument any more. Where a call passed `stream=False`, deleting those words is the whole migration.

*Narrowing.* The client has low-level request methods: `client.get`, `client.post`, `client.put`, `client.patch` and `client.delete`. Their `body=` argument survives, but whatever it receives is now always serialised as JSON. Raw `bytes`, which 0.x accepted there, belong in `content=`. An iterator that feeds a streaming upload goes in `content=` as well. Because 1.x replaced `httpx` with its maintained fork `httpx2`, the response type in such a call changes too:

```python
# 0.x
client.post("/v1/example", body=b"raw payload", cast_to=httpx.Response)

# 1.x
client.post("/v1/example", content=b"raw payload", cast_to=httpx2.Response)
```

*Transfer to the server.* The beta tool runner, `client.beta.messages.tool_runner()`, offered client-side compaction in 0.x through `compaction_control`. That argument was removed in favour of server-side compaction, a beta feature that the call requests with two arguments: the beta flag and a `context_management` value whose `edits` list contains a `compact_20260112` edit.

```python
runner = client.beta.messages.tool_runner(
    ...,
    betas=["compact-2026-01-12"],
    context_management={"edits": [{"type": "compact_20260112", "trigger": {"type": "input_tokens", "value": 100_000}}]},
)
```

All three are breaking changes. The first costs a deletion, the second a move of the payload to a different keyword, and the third a rewrite of the setting.